The developer of a fitness-coaching chatbot wants the backup model to work from different inputs than the main one, so extra request-level options go into the backup's settings. The Claude API rejects the call with a 400 `invalid_request_error`:

```text
fallbacks.{index}: '{field}' is not a supported field. Supported: model, max_tokens, output_config, speed, thinking.
```

The settings object is an entry in `fallbacks`, the list that server-side fallback uses. That beta feature (header `server-side-fallback-2026-07-01`) retries a refused request on another model. An entry supports five fields only: `model`, `max_tokens`, `output_config`, `speed` and `thinking`. The error means that the entry sets a field that only the request can set.

The message points to the entry by `{index}` and to the field by name. The developer removes that field from the entry. A valid entry is as small as this, with a permitted fallback model's ID filled in:

```json
{"model": "<permitted fallback model>", "max_tokens": 1024}
```